A support engineer at a software vendor is writing a troubleshooting tool for a team that supplies its own storage for Claude on Google Cloud's Agent Platform. The tool must show which bucket a region is set to use and, when verification has not passed, what went wrong.

Two types in the beta Claude API's Google-managed data controls match those needs. `BetaGoogleManagedStorageBucket` is the bucket configured for a region. `BetaGoogleManagedStorageFailedCheck` describes one check that a verification attempt failed.

He maps the first type to the tool's "configured bucket" line for the region. He maps the second to a single entry in its list of problems, since each such object stands for exactly one failed check. Both types belong to the `storage` control, which is the customer-owned storage control.